Colleagues who use a skill from a Claude organization's library don't receive a revised version until it has been approved; in the meantime they remain on the version approved earlier. On Team and Enterprise plans, the organization manages a skill once it is in the library, so changes must pass the same review. The way to deliver an update is to publish the skill again with "Publish to org."